**Prompt review: asking Claude Cowork for a brand skill**

A designer wants Claude Cowork to keep generated content on-brand and submits this draft for review:

```text
Write up our brand guidelines.
```

**Comment 1: nothing points at your documents.** Attach the folder that holds the brand docs so that its chip appears in the chat bar, and write "in this folder." That pairing signals that your guidelines, and not Claude's general knowledge of branding, are the authority.

**Comment 2: the output is not named.** A request for "brand guidelines" gets a one-time answer. Ask for "a shared skill called /on-brand" and the result is a reusable command.

**Comment 3: the scope is unstated.** Name the parts of the brand, such as color tokens, typography, spacing and voice. Claude then reads those portions of your docs first instead of guessing what counts as brand.

**Comment 4: there is no failure case.** The draft never says what happens when someone asks for something off-brand. The phrase "refuse off-brand patterns with a short reason" is what moves a skill from suggesting to enforcing. The reason also teaches the person who was refused.

The revised prompt, sent with the brand folder selected, resolves all four comments:

```text
Turn the brand docs in this folder into a shared skill called /on-brand. The skill should enforce our color tokens, typography, spacing, and voice rules on any content or UI it generates, and refuse off-brand patterns with a short reason.
```